**429 vs 529 vs 500 on Managed Agents: how do I tell them apart?**

*I'm writing retry logic and these three blur together for me. Isn't 529 just another rate limit?*

It isn't. Claude Managed Agents (beta) endpoints give the three statuses separate meanings:

| Status | `error.type` | Meaning |
|---|---|---|
| 429 | `rate_limit_error` | Too many requests were sent |
| 529 | `overloaded_error` | The service is temporarily overloaded |
| 500 | `api_error` | An internal server error occurred |

After a 429, read the rate limit headers to learn when to retry. A 529 reflects load on the service, and you should retry it with backoff. The error type for each sits in the inner `error.type` field of the JSON error body.